The Claude Security plugin for Claude Code expects a clean working tree at the start of a scan if you want to turn its findings into patches later. Commit all your changes and untracked files first, or stash them from your shell and leave them stashed until the scan ends:

```bash
git stash -u
```

After either step, start Claude Code in the repository and run `/claude-security`.